A dating app's developer opens a blank file to write a moderation prompt for profile bios and gets stuck on the first line, because nobody has decided what counts as unacceptable.

With Claude, the prompt is not the starting point. The first step in building content moderation is to write sample content in two piles: bios that should be flagged and bios that should pass. The developer deliberately adds edge cases and hard scenarios, the ones that a moderation system might struggle to handle, such as a harsh-sounding joke that is harmless or a polite sentence that is menacing. Only then does the developer review the samples and draw a well-defined list of moderation categories from them. That list names the kinds of content considered unsafe, and it goes into the prompt that tells Claude what the app needs moderated.